Kenji is building an internal dashboard that shows which teams have their own Claude Code configuration. Before writing his data models, he wants the exact type names and needs to know how many states a team's group can be in.

The RBAC Groups resource for Claude Code managed settings in the beta Claude API defines two types; RBAC means role-based access control. The first is an object type, `BetaClaudeCodeRBACGroupManagedSettingsSummary`. The second is a union type, meaning that a value takes one of several alternative forms:

```
BetaClaudeCodeRBACGroupStatus = BetaClaudeCodeRBACGroupStatusActive or BetaClaudeCodeRBACGroupStatusDeleted or BetaClaudeCodeRBACGroupStatusUnknown
```

A `BetaClaudeCodeRBACGroupStatus` therefore has three variants, named for active, deleted and unknown. Code that Kenji writes to handle this type needs three branches, including one for `BetaClaudeCodeRBACGroupStatusUnknown`.